**We self-host Managed Agents. Does that change the ZDR story for MCP, and who clears out the transcripts?**

It can, under one condition. The MCP connector, which connects Claude Managed Agents (beta) to Model Context Protocol (MCP) servers, is not eligible for ZDR (zero data retention). The sole exception is self-hosted Managed Agents under Legacy ZDR, so self-hosting matters only if Legacy ZDR also applies to you.

Clearing transcripts is your job. Sessions in Managed Agents are stateful resources, and their transcripts persist until you delete them.